Counting all of an organization's vaults in Claude Managed Agents (beta) needs nothing beyond a loop when the code is Python or TypeScript. Those two Anthropic SDKs keep requesting further pages while the list result is being iterated, advancing through `next_page` and never stepping backward. The feature is called auto-pagination, shown here in Python:

```python
total = sum(1 for _ in client.beta.vaults.list())
```